**`client.messages.create` in the MongoDB RAG tutorial**

`client.messages.create` is the Anthropic Python SDK call that sends the request to Claude in the March 2024 Claude Cookbook tutorial on RAG with Claude and MongoDB. It sets the model to `claude-opus-5-5` and `max_tokens` to 1024. A single user message concatenates the query with `search_result`, the string of retrieved articles.

```python
response = client.messages.create(
    model="claude-opus-5-5",
    max_tokens=1024,
    system="You are Venture Captital Tech Analyst with access to some tech company articles and information. You use the information you are given to provide advice.",
    messages=[
        {
            "role": "user",
            "content": "Answer this user query: "
            + query
            + " with the following context: "
            + search_result,
        }
    ],
)
```